**Design note: the sample set behind a Claude API effort sweep**

*Context.* A support agent built on the Claude API looks up orders and issues refunds through tools. We want to know whether a lower effort level would do the job. Effort controls thinking and tool-call depth, and a sweep replays the same sample requests at several levels to compare pass rate and cost.

*Decision 1: one field varies.* Each stored request is replayed byte for byte on a single model. Two cells differ only in this fragment:

```json
{"output_config": {"effort": "low"}}
```

```json
{"output_config": {"effort": "high"}}
```

Any other difference, such as reworded instructions or a second model, would make it impossible to attribute a change to effort.

*Decision 2: a known hard ticket is included.* Most tickets are order-status lookups, and easy tasks produce the flattest curves. A sample made only of them would favor the lowest setting. The support lead has supplied a disputed multi-order refund, because the hard tail is where higher effort earns its cost.

*Decision 3: the refund tool is stubbed.* Replaying a refund ticket would execute a tool that changes real state. Such replays must target a scratch environment or use stubbed tools, arranged before the first run. Where neither is possible, only the safe requests get swept and the report states that limit. No sweep justifies a production mutation.

*Decision 4: the sample is kept.* The resulting curve holds for this workload on this model only. The requests and the outcome check stay at the location the report names, ready for a re-sweep when the model, the prompt (in a major way) or the ticket mix changes.